A plant controller has been shown that some production rows would match the ERP after a cleanup of their part numbers. She has not decided yet, and she worries that a report run in the meantime will count those rows as matched.

In the Claude for Manufacturing plugin, the data-consolidate skill keeps such rows unjoined until the fix is approved. While the proposal waits, each row carries this status:

```
join_status: proposed_normalization
```

Only a yes from the user changes the value to `normalized`. The two values are separate because a downstream skill may look at nothing except the status field, and it must never take a proposal for a join. Until the controller agrees, the rows are visibly pending.